Luis looks after deployments for an online shop. His team pre-approved a broad set of commands in Claude Code months ago, and he now wants to stop one risky command without dismantling those approvals.

A blocking hook does this. Hooks are custom shell commands that Claude Code runs to evaluate permissions at runtime, and a PreToolUse hook runs before the permission prompt. When his hook detects the unwanted command, it should end with exit code 2:

```bash
exit 2
```

A hook that exits with code 2 stops the tool call before permission rules are evaluated. The block therefore applies even when an allow rule would otherwise let the call proceed.

An installed mod that handles `tool.check` can still approve the blocked call in a setup with no managed settings, no `managed-mcp.json` file, and no Team or Enterprise `/login` as the session's credential.